Holiday tags do not always need to appear on Etsy listings right away; a seller may prefer them to go live on a particular day. The Seasonal Planner for Etsy plugin in the Claude marketplace lets seasonal tag changes be set for a chosen day, and lets scheduled changes be viewed or cancelled. These functions belong to the skill named schedule-season-change.